**Reading and rearranging device line keys in Zoom Phone**

Fetching line key information for a Zoom Phone device uses the granular OAuth scope `phone:read:device_line_keys`, and updating line key positions in a batch uses `phone:update:device_line_keys`. Unlike the Common Areas and Dashboard scopes, these two are listed in a plain unsuffixed form as well as with `:admin` and `:master`. The endpoints are "Get device line keys information" and "Batch update device line key position", as named in the granular scopes reference of the partner-built Zoom plugin in anthropics/knowledge-work-plugins.